**Q: We keep missing the window to cancel contracts before they roll over, and everything lives in Ironclad. Is there anything in Anthropic's legal repo aimed at that?**

Look at `renewal-watcher` in anthropics/claude-for-legal. It is the managed-agent template paired with the commercial-legal plugin, and it watches a contract repository (Ironclad) for renewal and cancel-by deadlines. You direct it with a steering event, the instruction sent to its session, which sets the range of days to scan:

```
Scan renewals <X>–<Y> days out, flag playbook deviations
```

The leaf workers behind it are repo-reader, deadline-calculator and alert-writer, and only alert-writer has the `Write` tool. It is a cookbook rather than a finished product, so your team still has to adapt it to your contract repository and notification routing.